**Empty parentheses: where the Claude Python client gets its key**

Before a Python program can send tools and messages to Claude, it needs a client with an API key. The tool use examples for Claude Platform create that client with nothing between the parentheses, and no key string appears anywhere in the file. The key comes from outside the code, because the client looks in the process environment and reads the variable named `ANTHROPIC_API_KEY`.

```python
import anthropic

# The key is read from ANTHROPIC_API_KEY in the environment.
client = anthropic.Anthropic()
```